**One agent, many users, no shared cache hits**

Hannah operates a coding assistant for a few hundred engineers. All of them use the same preset system prompt, yet one engineer's requests never benefit from the prompt cache warmed by another's. The prompt carries details that differ from person to person: the working directory, memory and git status.

The Claude Agent SDK for Python addressed this in version 0.1.57, which added the `exclude_dynamic_sections` option to `SystemPromptPreset`, the type for a preset system prompt. The option enabled cross-user prompt cache hits by moving those per-user dynamic sections (working directory, memory, git status) out of the system prompt. Hannah's fix is to run version 0.1.57 or later and turn on `exclude_dynamic_sections` in the `SystemPromptPreset` that her assistant uses, so these three per-user sections no longer make each engineer's system prompt different.